A team that wants vendor agreements, NDAs or SaaS subscriptions checked against its own contract positions can find a plugin for that job in the Claude marketplace on claude.com. The check works from the team's playbook, whether the playbook was written for the sales side or for the purchasing side. The plugin that performs these reviews is listed under the name Commercial Legal.